A late result, in the vocabulary of async tools on the Messages API, is any `tool_result` for a call other than its first result. The first result is defined by position: it's the one in the `user` message immediately after the assistant message that made the call. Neither term says whether the call ends, which depends on whether the block has `status: "running"`. Late results work on Claude Opus 4.8 and newer models. A request to an older model that includes one returns a 400 error.